**We still copy numbers from the Console's Rate limits page into a wiki by hand. Is there a small Python script that dumps them instead?**

The Rate Limits API provides the same information as that Console page. This Python SDK loop prints every organization-level group:

```python
import anthropic

client = anthropic.Anthropic()

for entry in client.organization.rate_limits.list():
    models = f" ({', '.join(entry.models)})" if entry.models else ""
    print(f"{entry.group.type}{models}")
    for limit in entry.limits:
        print(f"  {limit.type}: {limit.value}")
```

The outer loop prints the group type and adds the model list only `if entry.models`, because `models` is `null` for groups that aren't model groups. The inner loop prints each limiter's type and value. Iteration fetches more pages as needed. Set `ANTHROPIC_API_KEY` to an Admin API key. Limits for Claude Managed Agents aren't included.